**Q: Which tools does the Papermark plugin for Claude give me for working with data rooms themselves? I'd like the exact names.**

A data room is Papermark's secure workspace for deal documents, and the Papermark plugin's Claude marketplace listing includes these tools for it:

- Rooms: `create_dataroom`, `get_dataroom` and `delete_dataroom`
- Folders in a room: `create_dataroom_folder`, `get_dataroom_folder` and `delete_dataroom_folder`
- Documents in a room: `attach_dataroom_document`, `detach_dataroom_document` and `list_dataroom_documents`

Going by their names, the first two groups create, retrieve and delete rooms and room folders. The third group attaches a document to a data room, detaches it, and lists the documents that a room holds.